After many rounds on a geometry problem, a retired professor wonders how a useful lemma from round 2 survives until the end, given that every planner starts fresh. In the math-proof plugin's siege skill, the answer is the running summary. Each round the judge, the sub-agent that plans the round, rewrites it from scratch into `DIR/round{r}_summary.md`, where DIR is the run directory and r is the round number. It must stay under 6000 words.

The new text does not extend the old one. According to the plan brief, it "REPLACES the previous summary and is the only memory later rounds (and the final proof assembly) have of what came before." For that reason the judge is told to carry forward everything still relevant. The lemma from round 2 has to be written again each round for as long as it matters.